A university's help desk gets two reports. A researcher is told her model is unavailable though she used it earlier, and a lab manager waits about three minutes per turn before being told to try again. Both use Auto mode in Claude Desktop on third-party (3P) through the university's LLM gateway, and new Code sessions in **Manual** mode work.

The gateway, or the provider behind it, is rejecting requests for the provider's Auto mode review. The status code determines the wording. With a `404`, Code shows `Model isn’t available`, and a task shows `This model isn’t available`. With a `500` that has a `request-id` header, the session retries for about three minutes, after which Code shows `Server error` and a task shows `Claude is temporarily unavailable. Try again in a moment.` None of these messages names Auto mode. The gateway needs to meet the review's requirements.